A new contributor to the Zoom plugin for Claude, Tomás, is adding a use-case for a support team whose work could involve Zoom Phone, Contact Center, or both. He wonders which part of the plugin is supposed to sort out requests like this and send them to the right product.

That job belongs to the `general` skill. Its preflight runbook says to use `general` as the routing hub for cross-product intent selection, meaning the place where a request is matched to the Zoom product it concerns. The same step, titled "Confirm Integration Surface," adds a check: confirm that each use-case links to the correct product skill chain, the sequence of product skills it hands off to. Tomás therefore follows the links from his new use-case and verifies that they lead to the product skills he intended.